An alerting rule for a plant-care chatbot on Claude Mythos 5.2 groups failures by exact error text, and one bug keeps showing up as several separate incidents.

The bug triggers the Claude API's history-editing check, a 400 raised when the system prompt, tool list or an earlier message changed after a `thinking` block was produced. Its wording is not fixed. After the core text, which says the block is "bound to a different conversation", the message can carry two additions. One sentence names the beta header, and it appears when that header wasn't sent; the relevant beta is `thinking-binding-controls-2026-08-01`. Another, optional sentence names the first message that changed.

Matching on the phrase "bound to a different conversation" groups these variants together. The full text is still worth storing, since the optional sentence points at the edit to investigate.